**"AI capabilities and limitations" (Claude Academy lesson)**

"AI capabilities and limitations" is a lesson in Claude Academy's AI Fluency for K-12 Educators course. It includes a 12-minute video and has three learning goals. By the end, learners can define generative AI and say how it differs from other AI types, recognize its key characteristics and technological foundations, and identify the major capabilities and limitations of current generative AI.